`left_click` and `type` are ordinary members (actions) of the beta browser toolset in Anthropic's Python and TypeScript SDKs, yet purchases, sent messages and accepted terms happen through members like them. The `confirm` approval callable can't identify those outcomes from the member name. For a person to approve them, `confirm` has to ask about these members as well as `javascript_exec` and `file_upload`.

```python
# Members your confirm callable asks a person about
GATED = {"javascript_exec", "file_upload", "left_click", "type"}
```